An electronics instructor, Paulo, wants to grade circuits automatically but knows that several different part choices can be valid. Anthropic and Diode Computers faced this when grading Claude's reference designs, the schematics showing what a chip needs to operate, as Anthropic described on December 12, 2025. Chip documentation is often underspecified about the exact components and parameters required. Their solution was to grade each reference design with a custom testbench. It avoided absolute assertions about the presence of individual components, such as "a 20uF capacitor between power and ground." It encoded higher-level requirements instead, such as "at least 22uF of capacitance between power and ground." The aim was to keep the signal the model gets accurate but not overly restrictive.